A hobbyist's small Windows program asks to join a video call, reports no error, and then waits forever. None of his event handlers ever run.

The likely cause is a missing message pump, a loop that takes Windows messages and dispatches them. The Zoom plugin's `video-sdk/windows` skill marks it critical, because the Zoom Video SDK for Windows delivers callbacks such as `onSessionJoin()` through Windows messages. Without a pump, `joinSession()` appears to succeed while callbacks never fire. The skill's quick start uses this main loop:

```cpp
bool running = true;
while (running) {
    MSG msg;
    while (PeekMessage(&msg, NULL, 0, 0, PM_REMOVE)) {
        TranslateMessage(&msg);
        DispatchMessage(&msg);
    }
    // Your application logic here
    Sleep(10);
}
```

The inner loop calls `PeekMessage` with `PM_REMOVE`, then translates and dispatches each message. The application logic follows, and `Sleep(10)` ends each pass.